**Q: What does "both-directions coverage" mean? It came up in a review of the eval for my Claude API search agent.**

It means that for each behavior you test, the eval has cases where the behavior should happen and cases where it should not. For a search agent, "searches when it should" needs the partner set "does not search when it shouldn't". Suppose that all of your cases are questions that require a lookup. An agent that searches on every single input, with no judgment at all, gets a perfect score. Add cases where a search is unnecessary, such as a request to rephrase a sentence that the user supplied, and grade a search there as a failure.